Madhav Chavan, co-founder of the education nonprofit Pratham, argued in Anthropic's customer story on Pratham for reversing the usual direction of assessment. "Instead of asking children questions about the curriculum, ask them what they know," he said. In his view, that flip could change the education system from a filtration mechanism into one offering differentiated pathways based on a child's interests and background knowledge. He tied the idea to new technology with the words "Before AI, this was not possible."